An executive assistant keeps hearing that his briefing papers bury the answer on page four. He wants an ordering that lets a busy reader get the decision first and the detail afterward.

One layout to study is `hiring_decision.md`, a sample report in the chief of staff agent folder of the anthropics/claude-cookbooks repository. Its company, TechStart Inc, and its numbers are fictional. The report opens with an executive summary that states a recommendation: "CONDITIONAL APPROVAL WITH STAGGERED APPROACH". A table then compares current with post-hiring metrics, with rows for monthly gross burn, monthly net burn, cash runway and break-even timeline. A reader who stops there has both the verdict and its financial effect.

Numbered sections follow with the supporting work:

1. Total Cost Analysis
2. Burn Rate Impact
3. Runway Analysis
4. ROI Analysis
5. Alternative Options Analysis